Tomás maintains a sales team's Windows app and wants a button that invites many contacts at once. He has searched everything related to meetings and found nothing.

He is in the wrong branch. The navigation guide in the partner-built Zoom plugin, kept in Anthropic's knowledge-work-plugins repository, shows that in the Zoom Windows Meeting SDK, batch inviting contacts goes through the auth service rather than the meeting service. Because the SDK is a tree of singletons that developers traverse, he has to follow the full path: `IAuthService` → `INotificationServiceHelper` → `IPresenceHelper` → `IBatchRequestContactHelper`. That last interface is at Level 4.

`IAuthService` has only two Level 2 children. One is `INotificationServiceHelper`, which starts the path above. The other is `IDirectShareServiceHelper`, a leaf, meaning it has nothing beneath it, so it does not lead to the contact helper.